**Q: My understanding is that Claude Code on Bedrock, Vertex and Foundry no longer rewrites the tool list when a tool connects late in a conversation. Accurate?**

Accurate, as of Claude Code 2.1.268. Sessions on Bedrock, Vertex and Foundry now keep the tool list byte-stable for the length of a conversation. A tool that connects late is loaded deferred instead of causing the list to be rewritten, which matches how first-party sessions work.

A second change in that release also aligned these three providers with first-party sessions: the system prompt delivers environment, model and settings details as attachments.